A command in a Claude Code plugin is one Markdown file in `commands/` that the user runs by name. It accepts the same frontmatter as a skill. The `about` command in `my-plugin` becomes `/my-plugin:about`:

```markdown
---
description: Summarize the repository
---

Summarize what this repository does in three sentences.
```

Commands are the older format. A skill is run by name in the same way and can also carry supporting files in its own directory, so write new ones as skills and reserve `commands/` for files you already have.